If a job involves Slack, the Claude Managed Agents onboarding flow suggests an MCP server for it while the agent is being configured and says right then that a credential will be needed. It does not ask the user to supply it yet. The actual request comes later and only one time, when the session (one run of the agent) is set up. The early notice is the flag, and the later request is the collection.